**How to read a streamed Claude API response**

These steps follow the reference answers in the Claude Cookbook guide "Retrieval augmented generation" (July 2, 2024), a notebook that uses the Python `anthropic` library. They describe the Claude API as of that date.

**1. Open the stream.** Call `client.messages.stream()` to request the response as a stream.

**2. Loop over the text.** The stream exposes a `text_stream` attribute. With the stream held in a variable named `stream`, iterate over that attribute:

```python
for text in stream.text_stream:
    print(text)
```

**3. Know both delta types.** A delta is an incremental change to a content block in the streamed response. The reference answers named two kinds, `text_delta` and `input_json_delta`. Code that inspects streamed events by delta type should account for both names, since `text_delta` is only one of the pair.

**4. Watch for overload inside the stream.** When usage is high, a streaming response may deliver an `overloaded_error` event. The same condition shows up as HTTP error code 529 when the request is not streamed. An application that moves from non-streaming calls to streaming therefore meets overload in a different form: as an event in the stream rather than as the 529 code.

| Item | Name or value |
|---|---|
| Method that starts streaming | `client.messages.stream()` |
| Attribute to iterate for text | `stream.text_stream` |
| Delta types | `text_delta`, `input_json_delta` |
| Overload while streaming | `overloaded_error` event |
| Overload without streaming | HTTP 529 |